**Claude gave me a weak answer. Do I jump to a bigger model or change something else first?**

Raise the effort setting first. Effort is the control that lets a Claude model think longer about a request, and Anthropic's advice from November 12, 2026, which applies whichever model you are on, is to try a higher effort before moving up a model. The test for moving up has three parts: Claude had the context, it clearly tried, and it still got the task wrong. When all three are true, step up, for example from Claude Haiku 5.5 to Claude Opus 5.5, or from Opus 5.5 to Claude Fable 5.2.